For a quick test or an automation script, you may want Claude Code subagents that last one session and leave no file on disk. Passing their definitions as JSON to `claude --agents` when launching does this, and the result is called CLI-defined subagents. On macOS, Linux and WSL the JSON goes in single quotes. In Windows PowerShell it is wrapped in a here-string, shown here with two subagents in one call:

```powershell
claude --agents @'
{
  "code-reviewer": {
    "description": "Expert code reviewer. Use proactively after code changes.",
    "prompt": "You are a senior code reviewer. Focus on code quality, security, and best practices.",
    "tools": ["Read", "Grep", "Glob", "Bash"],
    "model": "sonnet"
  },
  "debugger": {
    "description": "Debugging specialist for errors and test failures.",
    "prompt": "You are an expert debugger. Analyze errors, identify root causes, and provide fixes."
  }
}
'@
```